Claude enterprise search (Team and Enterprise plans) is a project that works differently from a standard Claude project. Anthropic manages its system prompt and optimizes it for search. The project is automatically provisioned for the organization, offers guided onboarding with recommended connectors, and receives automatic improvements from Anthropic. A standard project, by contrast, is a general-purpose workspace that a user creates. Its system prompt is customizable by users, its connectors are configured manually each time, and it stays static unless someone changes it.